**Our historian, ERP and maintenance logs all run on slightly different clocks. Will the root-cause-capa skill just line them up and correlate anyway?**

No. The root-cause-capa skill in the Claude for Manufacturing plugin, which investigates nonconformances and drafts the 8D corrective action report, names timestamps misaligned across systems as its highest-risk failure mode. It instructs Claude to detect the misalignment and refuse to correlate across sources when no verified clock alignment exists. Its reasoning is that "a spurious correlation stated confidently is worse than no answer." The refusal does not end the investigation. Analysis that does not depend on time still runs, and the output says which analysis ran and which correlation was refused.